A team preparing a quarterly business review (QBR) deck for a customer can have Claude gather account history from Salesforce and fetch recent call notes through the Google Drive connector. Saving the format as a skill means the next QBR deck can follow the same format and steps. Anthropic gave this example on October 6, 2026 to show connectors and skills at work in the Claude for Google Workspace add-on, then in public beta.